While debugging an agent that summarizes long reports, a developer named Lucas notices that the prompts in his tracing tool stop partway through. He suspects a size cap somewhere in the export.

One place to check is `items.traces.max_content_bytes` in the Anthropic Terraform provider's `anthropic_beta_telemetry_destinations` data source. This read-only Number is the most bytes of content that one exported span can contain. Content means model prompts and responses, and tool inputs and outputs. The API shortens longer content to this size before it delivers the span, which would explain text that arrives cut off.

If Lucas sees a number, that is the telemetry destination's limit for each span, and it applies once `content_mode` is `content`. If he sees `null`, only the API's maximum applies.